# Troubleshooting: a service account will not archive

This entry covers failed calls to the Claude API's beta endpoint `POST /v1/organizations/service_accounts/{service_account_id}/archive`, which archives a service account, a named non-human identity in an organization.

**The request comes back with HTTP 400.** Check whether a federation rule still points at the account. The endpoint rejects the request with a 400 when at least one live (non-archived) rule targets the service account, just as issuer archival does. Rules that are already archived do not block the call. Either archive each remaining rule or switch its target to a different service account, then send the request again.

**The request comes back with HTTP 403.** Inspect the response body and read `error.details.error_code`. This endpoint has two documented codes, and both use status 403:

- `api_key_requester_unconfirmed`
- `sandbox_egress_restricted`

Since the status is identical for the two, the `error_code` value is what tells them apart.

**You are authenticating with an Admin API key.** Archive Service Account does not accept Admin API keys. It requires an OAuth access token whose scope is `org:admin`, so confirm both the kind of credential and its scope. Running `ant auth login --scope org:admin` produces a suitable token, and so can a workload identity federation rule.

**The failure matches none of these.** The cases above are not the full set of possible errors. Like any Claude API method, this one can also return the general HTTP errors.